After adding an `x-api-key` header to `ANTHROPIC_CUSTOM_HEADERS` for a quick experiment, Fatima notices that her Rust batch job no longer sends requests to the address stored in her profile. `ANTHROPIC_PROFILE` is still set, so she suspects a bug.

The header is the cause. The Anthropic Rust SDK skips its credential search if an `authorization`, `api-key` or `x-api-key` header is set, whether through the builder's `default_header` method or in the `ANTHROPIC_CUSTOM_HEADERS` environment variable. That search is how `build` finds the profile named by `ANTHROPIC_PROFILE`, a workload identity or the active profile when `ANTHROPIC_API_KEY` and `ANTHROPIC_AUTH_TOKEN` are unset. Once it is skipped, a profile's base URL is not used either.

To get the profile and its base URL back, Fatima removes the `x-api-key` entry from `ANTHROPIC_CUSTOM_HEADERS` and checks that her `default_header` calls set none of the three header names.